In the C# SDK for Claude Managed Agents (beta, under `client.Beta`), `stream.Enumerate()` yields a session's events to an `await foreach` loop. When that loop awaits each custom tool run or approval inline, it answers one tool call at a time and reads no further events until the current answer is done.

```csharp
await foreach (var e in stream.Enumerate())
{
    // an inline await of a tool or an approval holds up the next event
}
```

Here `stream` is the session's open event stream. Slow custom tools and slow approvals belong in their own tasks, so that the loop keeps reading.